**One request is enough for one image question**

Asking Claude about a picture takes a single Messages API request. A developer copying Anthropic's vision example will find two calls that use an identical image, one embedding it and one linking to it, and should keep just one of them. The calls demonstrate interchangeable options: the embedded version uses the `base64` source type, while the linked version uses the `url` source type.